`This session is still open somewhere else`, in the Claude Code VS Code extension, has two remedies depending on what else is running. If you have the conversation open elsewhere, exit `claude` in the terminal where it's running, or close the conversation in the other VS Code window. If you have nothing else open, wait about 10 minutes: a process left from before the extension restarted usually ends within that time. Click **Open here anyway** after the other process has ended.